Which test decides whether a worker may be treated as a contractor depends on both the jurisdiction and the purpose, according to Anthropic's employment-legal plugin. If someone asks "Can we classify this person as a contractor?" before the facts are clear, the question is sent to `/employment-legal:worker-classification`. The routing instruction appears in the wage-hour-qa skill, the plugin's wage/hour and employment Q&A skill in the GitHub repository anthropics/claude-for-legal.